**Q: The main file of the earnings-analysis skill seems fairly high level. Where do the detailed instructions live?**

The earnings-analysis skill, which ships in the earnings-reviewer agent plugin of Anthropic's financial-services repository, points to three reference files:

- `references/workflow.md` holds detailed Phase 1-5 instructions, with step-by-step procedures for data collection, analysis, chart generation and report creation.
- `references/report-structure.md` holds page-by-page templates, table formats and formatting requirements for the DOCX report.
- `references/best-practices.md` holds examples of good and bad headlines, tips for success, common mistakes to avoid and a quality checklist.

For page layout, open `references/report-structure.md`; for the final check before delivery, the skill directs you to `references/best-practices.md`.